**Q: I'm new to Entra. My MCP server for a Claude connector is on `*.azurewebsites.net`, and Entra won't accept its URL as an Application ID URI. What am I missing?**

Your tenant hasn't verified that domain. By default, Microsoft Entra rejects a URL on an unverified domain, such as `*.azurewebsites.net` or a vendor's hostname, while the app registration issues v1.0 access tokens. On the API's app registration, select **Manifest**, set `requestedAccessTokenVersion` in the `api` object to `2`, and select **Save**. Do this before adding the URL.

Check one thing first: the change alters the access tokens that every calling app receives for this API. Confirm that each service validating those tokens accepts v2.0 tokens, including your MCP server, no matter who runs it.